Writing `stream, err :=` out of habit is a mistake when fetching Claude batch output in Go, because this call yields a single value. Errors are checked once iteration stops, and the stream needs closing.

```go
stream := client.Messages.Batches.ResultsStreaming(ctx, batch.ID, anthropic.MessageBatchResultsParams{})
defer stream.Close()
var ids []string
for stream.Next() {
    result := stream.Current()
    ids = append(ids, result.CustomID)
}
if err := stream.Err(); err != nil {
    log.Fatal(err)
}
```

The method behind this pattern is `client.Messages.Batches.ResultsStreaming`, the Go SDK's way to read Message Batches API results.